`page.data` holds the items of a single page of list results in the Anthropic TypeScript SDK. You get the page object by awaiting a list method of the Claude API, such as `client.messages.batches.list()`. The same object offers `hasNextPage()`, which serves as the loop condition, and `getNextPage()`, which you await to move forward.

```typescript
const client = new Anthropic();

let page = await client.messages.batches.list({ limit: 20 });
for (const messageBatch of page.data) {
  console.log(messageBatch);
}

while (page.hasNextPage()) {
  page = await page.getNextPage();
  // read page.data again here
}
```